# RTMSManager and the @zoom/rtms SDK compared

The Zoom plugin for Claude includes a quickstart for Zoom Realtime Media Streams (RTMS) that offers two routes to a working RTMS server. RTMSManager is the recommended one, and the `@zoom/rtms` SDK is the second option.

| | RTMSManager | `@zoom/rtms` SDK |
|---|---|---|
| Where it comes from | Zoom's official samples: `git clone https://github.com/zoom/rtms-samples.git`, `cd rtms-samples/boilerplate/working_js`, `npm install` | `npm install @zoom/rtms express` |
| Audio | `'audio'` event with `{ buffer, userName }` | `onAudioData` |
| Screen share | `'sharescreen'` event with `{ buffer, userName }` | `onScreenShareData` |
| Transcript | `'transcript'` event with `{ text, userName }` | `onTranscriptData` |
| Chat | `'chat'` event with `{ text, userName }` | `onChatData` |

The shapes of the handlers differ. RTMSManager hands each `RTMSManager.on(...)` listener a single object, which holds a `buffer` for audio and screen share or a `text` for transcript and chat. The SDK calls all four of its callbacks with the same three arguments, `(data, timestamp, metadata)`, and the participant's name is read from `metadata.userName`.

```javascript
// RTMSManager
RTMSManager.on('transcript', ({ text, userName }) => {
  console.log(`${userName}: ${text}`);
});

// @zoom/rtms
client.onTranscriptData((data, timestamp, metadata) => {
  console.log(`${metadata.userName}: ${data}`);
});
```

With the SDK, the app builds the client itself. It listens through `rtms.onWebhookEvent(({ event, payload }) => ...)` and ignores every event except `meeting.rtms_started`, `webinar.rtms_started` and `session.rtms_started`. For those three it creates `new rtms.Client()`, attaches the callbacks and calls `client.join(payload)`. The SDK accepts `meeting_uuid` and `session_id` transparently, so that one `join` call covers payloads carrying either identifier.